**Worked example: resuming an interrupted invite run in Claude Enterprise**

A Python script was inviting three people to a Claude Enterprise organization through the Admin API when it stopped after the second address. Running it again from the top would fail at once, because creating an invite for an address that already has a pending one returns 400. Reading the current invites first avoids that.

```python
import anthropic

client = anthropic.Anthropic()
wanted = ["ana@example.com", "ben@example.com", "chi@example.com"]

pending = {
    invite.email
    for invite in client.organization.invites.list(limit=20)
    if invite.status == "pending"
}

for email in wanted:
    if email not in pending:
        invite = client.organization.invites.create(email=email, role="user")
        print(invite.id, invite.expires_at)
```

The Enterprise Admin API key needs `write:members` to create and `read:members` to list (`GET /v1/organizations/invites`). The same read scope covers a later check on a single invite through `GET /v1/organizations/invites/{invite_id}`:

```python
invite = client.organization.invites.retrieve("invite_01QrStUvWxYzAbCdEfGhIj")
print(invite.status)
```

Skipping pending addresses removes one cause of a 400. Two others remain for the third address:

- **The address already belongs to a member.** The error names the existing resource, and no invite is needed.
- **No seat is free.** This applies to plans with a finite seat pool. Each invite takes a seat from the lowest tier with availability, and the script cannot ask for a different tier. If the first two invites used the last seats, the third request fails and the API does not purchase another. Someone adds seats through the organization's plan management, and the script can then run again unchanged.

The script assumes that the identity provider does not provision users automatically (JIT or SCIM). If it does, API invites cannot be created.